**Keeping an error page out of an image request**

A request for an image URL can come back with an error page, and code that encodes whatever arrives would package that page as image data for the Claude API. Python code should stop at the failed download instead. For this reason the Claude Cookbook's tutorial on passing images (March 3, 2024) puts one line between the `httpx` download and the base64 step: a call to `raise_for_status()` on the response object.

```python
image_response = httpx.get(IMAGE_URL, follow_redirects=True)
image_response.raise_for_status()
IMAGE_DATA = base64.b64encode(image_response.content).decode("utf-8")
```

Here `IMAGE_URL` is the picture's address, and `httpx` and `base64` are imported modules.